**Q: Duplicate parent rows in QuickBooks sales by customer. Which one stays, and when do I filter?**

Keep the parent summary row, and filter first. The QuickBooks sales-by-customer summary returns both a parent summary row and a total row with the same figure for customers that have sub-customers or jobs. The report-builder skill in Anthropic's small-business plugin tells Claude to drop the rows whose metadata type marks them as a total, and to do so before ranking, summing or computing concentration. It calls the parent summary row "the real one." The skill is firm about the cost of skipping this step: "Concentration built on unfiltered rows is wrong every time, not occasionally."